An estimator reviewing a priced job needs to know which route supplied each rate: an environment variable, a confirmed value in the plant profile, or a placeholder there. To answer that, a short marker sits beside the value on the internal artifact. It reads `MFG_LABOR_RATE` for a labor rate from the environment, and otherwise *plant profile (confirmed)* or *plant profile (placeholder)*. The practice is part of how the Claude for Manufacturing plugin resolves rates.